**Our on-call queue sorts by OCSF `severity_id`, and all the Claude Security posture events sink to the bottom. How do I get the important ones noticed?**

Rank them in your detection rules. The OCSF (Open Cybersecurity Schema Framework) 1.6.0 mapping for Compliance API Security posture activities sets `severity_id` to `1` (Informational) on every event, whatever the activity reports, so sorting on that attribute separates nothing. Priority belongs to the alert: the detection rule that raises an alert sets its priority. Leave `severity_id` at `1` in your mapping code, give each detection rule the priority you want, and have the queue order alerts by that priority.